**The `org:admin` OAuth access token for Service Account Workspace Member endpoints (Claude API, beta)**

An OAuth access token with the `org:admin` scope is the credential required by every Service Account Workspace Member endpoint in the Claude API's beta organization calls: list, create, get, update and delete. The token has two possible origins. One is a workload identity federation (WIF) rule, and the other is the login command below. Admin API keys are not accepted by any of these five endpoints.

```
ant auth login --scope org:admin
```